**Volumes of deleted sessions across releases**

Deleted-session volumes are `/workspace` volumes that remain on a Kubernetes cluster after their self-hosted Claude Managed Agents sessions were deleted. Some earlier releases keep them. The current release frees a deleted session's volume, usually within 20 minutes. An upgrade from one of those earlier releases removes the kept volumes permanently, so any files still needed have to be copied out before the upgrade begins.